Adding a new cookbook to Claude Cookbooks (anthropics/claude-cookbooks) follows four steps set out in the repository's CLAUDE.md:

1. Create the notebook in the appropriate directory.
2. Add an entry to `registry.yaml` with title, description, path, authors and categories.
3. Add author info to `authors.yaml` if the contributor is new.
4. Run the quality checks and submit a PR.